`references/style-guide.md`, the detailed guide of the `code-standards` skill in the sample `code-quality` plugin (plugin-dev, anthropics/claude-plugins-official), has three JavaScript/TypeScript rules. It says to use `const` by default, `let` when reassignment is needed, and never `var`. It calls for function expressions for consistency, and it prefers async/await over promise chains.

```javascript
// Good
const MAX_RETRIES = 3
let currentTry = 0

const calculateTotal = (items) => {
  return items.reduce((sum, item) => sum + item.price, 0)
}
```